Input validation in the organization webhooks API (Claude API, beta) answers with a `400` and a message you can act on. A `url` that breaks the endpoint field rules gets a message saying what's wrong, as does a create request that lists no event types. When `enabled_events`, the list of event types an endpoint receives, includes a type that organization webhook endpoints don't accept, the message lists the accepted types.